**What is `templates/paging-log.md` in the On-Call Kit for?**

It is the template for a monthly paging log in Anthropic's On-Call Kit, the GitHub repository anthropics/oncall-kit, which puts Claude in a team's incident channel. The kit has Claude append an entry to this log on every page or no-page decision, a requirement set by rule 3a of the kit's CLAUDE.md. A decision to leave someone unpaged is recorded just as a decision to page is. The template's title carries a month placeholder, `# paging-log.md — {{YYYY-MM}}`, and it lays out the format that each entry follows. The repository is a reference implementation that is not maintained and does not accept contributions.